**I added cache token counts to my Claude Code status line, and now I'm staring at two numbers with no idea what "good" looks like. Help?**

Compare them as a ratio. When `cache_read_input_tokens` (tokens served from the prompt cache) is high relative to `cache_creation_input_tokens` (tokens written to it), caching is working well.

The warning sign is a creation count that stays high turn after turn. That pattern means something is changing in your prefix, the start of each request that the API matches against content it recently processed. The match is exact, so a change anywhere in the prefix recomputes everything after it. A change to the set of loaded tool definitions is one such trigger, because those definitions sit in the system prompt at the front of the request.